**Q: So, fun story: testers keep asking our Claude car insurance chatbot about everything except insurance. How do I score whether it stays in its lane?**

Track topic adherence, which measures how well Claude stays on topic. For a car insurance support chatbot, aim for 95 percent of responses to be directly related to car insurance or to the customer's specific query. For a different product, apply the same measure to your own subject.

The metric corresponds to the conversation management task of a support chatbot: staying on topic and redirecting off-topic questions to relevant subjects. In the ideal car insurance interaction, when a customer asks something unrelated to insurance or cars, Claude clarifies that it does not discuss unrelated topics and steers the customer back to car insurance.